The supported-model list for thinking titles, the Claude Messages API's beta status lines streamed during thinking, holds 20 IDs: `claude-fable-5-2`, `claude-mythos-5-2`, `claude-fable-5-1`, `claude-mythos-5-1`, `claude-fable-5`, `claude-mythos-5`, `claude-mythos-preview`, `claude-opus-5-6`, `claude-opus-5-5`, `claude-opus-5`, `claude-sonnet-5-6`, `claude-sonnet-5-5`, `claude-sonnet-5`, `claude-haiku-5-5`, `claude-haiku-4-5-20251001`, `claude-opus-4-8`, `claude-opus-4-7`, `claude-opus-4-6`, `claude-sonnet-4-6` and `claude-opus-4-5-20251101`. The feature works on Claude 4 and later models, under adaptive thinking as well as extended thinking. On Amazon Bedrock's `bedrock-runtime` endpoint, Claude 4.6 and earlier models might reject the beta header with a 400 error.